Marta has just taken over a small in-house legal team and wants a quicker way to pull together context for its work. The legal plugin in Anthropic's GitHub repository anthropics/knowledge-work-plugins includes a skill for this, named `brief` and defined in `legal/skills/brief/SKILL.md`. Invoked as `/brief`, it generates contextual briefings for legal work in three modes: the daily brief, the topic brief and the incident brief.

Before rolling it out, Marta needs to know its limit. The command assists with legal workflows but does not provide legal advice. Its briefings should be reviewed by qualified legal professionals before anyone relies on them, so a lawyer on her team reads each brief before it informs a decision.